**`request_counts` on a `MessageBatch`**

`request_counts` tallies the requests in a Claude Message Batch by status. Its five number fields are `processing`, `succeeded`, `errored`, `canceled` and `expired`, each with a default of 0, and their sum always matches the total number of requests in the batch. Every request starts as `processing` and moves to another status only once processing of the entire batch ends. Until then, `succeeded`, `errored`, `canceled` and `expired` remain zero.